`Projected token cost` and `Per-component (rounded)` are the two cost sections in the output of Claude Code's `claude plugin details` command. The first shows the always-on tokens that the plugin adds to every session. The second gives always-on and on-invoke estimates for each skill, agent, and command. A plugin with no skills, agents, or commands gets no `Per-component (rounded)` section.